**My parser can't find a text block**

*I loop over `content` looking for the assistant's text, and after a summarize call with thinking enabled there's nothing. Malformed response?*

The response is correct. When an on-demand compaction request (beta, header `compact-2026-09-04`) succeeds on the Claude API, `content` holds exactly one item, a block whose `type` is `"compaction"`. Neither a reply nor any thinking comes back beside it. The `stop_reason` is `"compaction"`, which gives your parser something to branch on:

```json
{
  "content": [
    { "type": "compaction", "content": "Summary of the conversation: ...", "signature": "EuYBCkQY..." }
  ],
  "stop_reason": "compaction"
}
```

That excerpt omits fields such as `id`, `model` and `usage`. Read the summary from the block's own `content` field, and keep the entire block to send at the start of later requests.